Gabriel handles marketing for a small shop and uses a few skills that sync into Claude Code from claude.ai. He remembers them listed with a long prefix, in the form `anthropic-skills:<name>`. After an update he scans the `/` menu for that prefix, finds nothing, and thinks the skills have vanished.

They are listed under shorter labels. Claude Code 2.1.281, released September 23, 2026, changed four places to show skills synced from claude.ai by their short name: the `/` menu, `/skills`, `/context` and the Installed list in `/plugin`. There was one condition: the short name was used when no other command already had that name. So Gabriel looks for the plain skill name in `/skills` or the `/` menu, and the short-name display doesn't apply to a synced skill whose name another command shares.